Tagging a photo archive takes an agent many hours, and the stock-image startup has nobody to click "approve" throughout. It still wants some check on each action.

The `auto` permission policy in Claude Managed Agents (beta) fits. A person cannot approve every call in a long run, so the server checks each one and can allow it, deny it or pause it for approval. A Python entry in the agent toolset's `configs`:

```python
{"name": "write", "enabled": True,
 "permission_policy": {"type": "auto"}}
```

Pair `auto` with four safeguards: limited networking, a key with narrow permissions, a budget and an alert on idle sessions. A paused session waits indefinitely.

`auto` is not a human checkpoint. If an editor must review calls to the publishing tool before they run, that tool needs `always_ask`.